# How to keep working with Claude Code away from your desk

Claude Code sessions can move between mobile, web, desktop and terminal. A *local* session runs on your machine, and a *cloud* session runs in the cloud.

**1. Get Claude Code on your phone.** Download the Claude app for iOS or Android and tap the Code tab. To send tasks from any Apple device through iMessage, install the plugin from the official marketplace:

```
/plugin install imessage@claude-plugins-official
```

**2. Take control of a session that is already running locally.** Inside that session, type:

```
/remote-control
```

You can now steer it from your phone or from the web. To avoid doing this for each session, open `/config` and turn on "Enable Remote Control for all sessions".

**3. Start a new local session from the phone.** This uses the shell command, which has no leading slash:

```
claude remote-control
```

With it, the mobile app can spawn a new local session. It is available on Pro, Max, Ultra, Team and Enterprise plans, with CLI v2.1.51 or later.

**4. Bring a cloud session back to your machine.** When you return to your desk, continue cloud work locally with either form:

```
claude --teleport     # from the shell
/teleport             # from inside a session
```

Teleport and remote control point in different directions. Teleport continues a cloud session on your computer, while remote control reaches a local session from another device.

Remote control is off by default, and your organization's policy may disable it. A "not available" reply most likely means that your admin has not enabled it for your workspace.